To function like a much larger organization, a lean startup can lean on AI in three areas especially. One is research, another is agentic coding (directing AI in plain language to build software), and the last is the automation of workflows for key business operations. This three-part list is Anthropic's, given under the heading "AI tool capabilities for lean startups" in "The founder's playbook: Building an AI-native startup."